**I'm new to this program. If Anthropic suspends our model access, is it fine for our Specialized Access product to just go offline for a while?**

It is not. The Anthropic Cyber Defender Program Requirements, which apply to organizations approved to offer managed services or constrained products through the Cyber Verification Program, require a Constrained Offering at the Specialized Access tier to have a fallback in case model access is suspended. You must design and operate the product so that its availability to Approved End Customers does not depend on uninterrupted access to a Program Model, including by failing over to a Claude model that is not a Program Model. A suspension can be broad: without per-customer identifiers on requests, Anthropic may need to suspend access for the entire offering to address suspected misuse.